ZDR, short for zero data retention, is unavailable for Claude Managed Agents (beta) apart from one case: self-hosted Managed Agents under Legacy ZDR. The reason lies in how sessions work. A session, which is also where uploaded files are mounted for the agent, is a stateful resource, and its transcript persists until you delete it.